# Handover memo: three Inference hooks controls a new Owner should know

You now hold the Owner role in our Claude Enterprise organization, which carries the `organization:manage` permission needed to configure Inference hooks, the feature that sends prompts and tool calls to our AI security server for an allow or deny verdict. These are the controls that are easiest to misjudge.

| Control | Location in claude.ai | Effect |
| --- | --- | --- |
| **Enforce verdicts** | Inference hooks settings page | Off pauses every check and leaves the settings page usable |
| **Allow for your organization** | **Data and privacy** settings | Off ends every check and makes the Inference hooks settings unavailable until it is on again |
| **Rotate secret** | Under **Request signing** | Replaces the signing secret |

**Enforce verdicts** is the switch for server maintenance. Expect about a minute before all checks stop and traffic to the server ends, and remember that requests already in flight finish under the previous setting. It will not switch itself back on. Automatic recovery exists only for trips of the circuit breaker, the mechanism that halts enforcement after sustained server failures.

**Allow for your organization** is the broader switch. Turning it on again clears a tripped breaker, but it also forces **Enforce verdicts** off, so nothing is inspected until you enable enforcement yourself.

Neither switch deletes our setup. The endpoint configuration, custom headers and signing secret survive both.

**Rotate secret** does discard something: after a click, the old secret can't be retrieved any more, and the new one is revealed a single time, so capture it when it appears. In an organization with no secret yet, the same button is labeled **Generate secret** and creates the first one.